**My Anthropic MCP tunnel on Docker Compose isn't working and I don't know where to look first. Which logs matter?**

The `/create-docker-mcp-tunnel` command, part of the mcp-tunnels plugin in anthropics/claude-plugins-official, names two primary diagnostics. The cloudflared log covers the tunnel agent, so it shows problems with the token and with reaching the tunnel edge. The mcp-proxy log covers Anthropic's proxy container, so it shows config, certificate and routing problems.

```bash
docker compose logs cloudflared
docker compose logs mcp-proxy
```

The command also recommends an order for diagnosis. Check the outbound connection first, then the inner TLS handshake that mcp-proxy terminates, and then routing to your upstream MCP server.